**Q: I'm new to arbitration research, so apologies if this is basic. What is actually behind Jus AI in the Claude marketplace, and what is it supposed to help me do?**

Jus Mundi says that it combines two things. The first is its curated arbitration database, which the company calls the world's largest. The second is what it terms Jus AI's "agentic intelligence". According to the Claude marketplace listing for Jus AI by Jus Mundi (Light Mode), the combination helps users with three tasks: analyzing cases, identifying winning arguments and delivering verified citations. Jus Mundi adds that this help extends across multiple jurisdictions and languages. These are the company's own claims about its product, including the statement about the database's size.